**`schema_enforcement_failed` on a message thread**

`schema_enforcement_failed` is a `stop_reason` that models later than Claude 5.5 can return in the rare case that a response doesn't match your schema. If a stream has already sent part of a strict tool call, the mismatch can surface as an `error` event instead. On a Claude API message thread (the beta feature that holds the conversation server-side), leave that response's tool calls unexecuted and don't continue the thread, even if the API stored the response. Treat a dropped stream the same way when the request uses a strict tool or a JSON output format.